A translation-review agency uses different Claude models for different jobs and wants each to reason about tricky idioms before ruling on them. Its developer is writing an allowlist so that the config loader rejects model IDs lacking that ability.

The ability is thinking, Claude's working-out before it answers. These model IDs support it, written as a Python set:

```python
THINKING_MODELS = {
    "claude-fable-5-2", "claude-fable-5-1", "claude-fable-5",
    "claude-mythos-5-2", "claude-mythos-5-1", "claude-mythos-5",
    "claude-mythos-preview",
    "claude-opus-5-6", "claude-opus-5-5", "claude-opus-5",
    "claude-opus-4-8", "claude-opus-4-7", "claude-opus-4-6",
    "claude-opus-4-5-20251101",
    "claude-sonnet-5-6", "claude-sonnet-5-5", "claude-sonnet-5",
    "claude-sonnet-4-6",
    "claude-haiku-5-5", "claude-haiku-4-5-20251001",
}
```

Two of the twenty IDs include a date, `claude-haiku-4-5-20251001` and `claude-opus-4-5-20251101`. Support doesn't mean identical settings everywhere. In the Messages API, thinking is on by default, `thinking: {"type": "disabled"}` turns it off only on models that accept that value, and where it is off by default, setting `thinking` turns it on.